The canva-creator skill, part of Anthropic's small-business plugin, has a fallback for when Canva's API quota is reached despite budgeting and pacing. Claude is told to stop instead of looping on retries and to show the owner the progress made so far. It then asks which of three routes the owner wants: dropping to single candidates per row, pausing for an hour, or moving on to captions with the designs already done.